**Hi! The Enterprise Frontier Safeguards card says Ineligible, and saving the workspace throws a Human Review error. Who at my company can fix this?**

That label can show up when your organization's policy requires Anthropic Human Review. If so, ask an admin to change the policy.

The other possible cause with Enterprise Frontier Safeguards (EFS, beta) is that your organization lacks Anthropic's approval to turn off Anthropic Human Review. An Organization Admin fixes that by accepting the terms. When no terms are offered, ask your Anthropic account team.

If you have the approval and the policy allows it, reload the Claude Console page and save once more. Contact your account team should the error reappear.